During her team's first week with Claude on GitHub pull requests, Lucía keeps getting comments about where Claude is supposed to run.

They come from PR Steward, the Claude Code feature that watches pull requests, and they concern the environment it runs in. If the comment says `your Claude organization hasn't picked where it runs yet`, an Owner must select an environment for PR Steward. If it says `it can't use the environment that your Claude organization picked for it`, an Owner must select another one. In both cases Lucía then comments `@claude steward`.

A third comment, `Claude PR Steward couldn't start on this pull request because the setup script`, goes to a different person. Someone who can edit that environment has to fix its setup script, and then PR Steward is started again.